Internal use and customer use of Claude belong in separate cloud accounts when a company has both. Internal use means things like assistants, coding help, or data analysis for your own team, and customer use means a product or service for people outside your business. Having them separated is a prerequisite for linking the accounts in Anthropic's Verification Portal.